Late one evening, a developer named Farida sends a request to Claude and gets no answer, only a message saying that the output was blocked. She assumes that her own code is broken and spends an hour adding log lines before she reads the wording closely: "Output blocked by content filtering policy".

That text is an error that users of Anthropic's products can receive, and Anthropic has written up why it occurs. The explanation is in the Claude Help Center (support.claude.com), in the "Privacy and legal" collection, under the title "Why am I receiving an 'Output blocked by content filtering policy' error?". Farida might not think to look among privacy and legal articles for an error message, but that collection is where the article is filed, and its title repeats the error's exact wording.